**Text watermark: models, platforms, and an exception**

The text watermark is Anthropic's mark on AI-generated text. Release notes dated November 16, 2026 reported that it was carried by text from Claude Opus 4.6, Claude Opus 4.5, Claude Sonnet 4.5, and Claude Haiku 4.5. Coverage was limited to supported platforms. One exception applied: text might not carry the watermark if the request set `temperature`, `top_p`, or `top_k` to a non-default value.